A reporting tool at an engineering consultancy checks whether the status in a logged sign-off equals the status in today's security results. Every comparison fails because the words differ.

The Compliance API uses separate values for `status` in the Security posture endpoint response and in an Activity Feed attestation activity. They pair up while the attestation is in effect:

| Response `status` | Activity `status` |
| --- | --- |
| `attested_completed` | `completed` |
| `attested_accepted_risk` | `accepted_risk` |
| `failed_check_accepted_risk` | `accepted_risk` |

Two response values lead to `accepted_risk`, so the lookup should run from the response value to the activity value. No response status pairs with the activity value `control_failed`, which is an attestation as Failed. The tool should replace its equality test with this table and apply the pairing only to attestations in effect.